The Agents IG, a related group in the Model Context Protocol (MCP) community, evaluates agent-backed MCP use cases and a possible Agents Extension. That evaluation is outside the scope of the Tasks and Events Working Group. The two are still linked: agent-as-tool, remote-agent, and supervisor/sub-agent patterns depend on Tasks and on task completion notifications. The Agents IG therefore provides use cases and requirements, and the Tasks and Events WG owns the protocol surface.